**`deniedMcpServers` and Claude Code Remote**

`deniedMcpServers` is the setting that blocks the Claude Code Remote MCP server from connecting to a Claude Code cloud session, whereas `permissions.deny` rules remove its tools. Claude Code Remote is the server Anthropic's control plane attaches under one of three names. Add each as a `serverName` entry, leaving off the `mcp__` prefix that deny rules use:

- `Claude_Code_Remote`
- `claude-code-remote`
- `bf7c680d-5fdc-5ef4-b4a0-abadb619bf0a`

Operators use this in self-hosted environments, which run cloud sessions on their own infrastructure and are in public beta on Team and Enterprise plans.